Dele, a geneticist, is deciding whether a course on AI is worth three hours. His complaint so far is that he gets confident answers and has no way to tell how they were reached, so he redoes the analysis by hand. The Claude Academy course AI Fluency for Scientists (beta) lists three abilities that learners leave with, and one addresses his problem directly: asking for answers that can be checked, with the code, assumptions and sources shown. The second is getting help with the analysis of sensitive data without sharing that data. The third is handing off a whole workflow and testing whether the result can be trusted. Dele practices these mostly through hands-on exercises in Claude.